Before a cache can be warmed, the request has to tell the Claude API which content to cache. The Python example of speculative prompt caching in the Claude Cookbook (May 15, 2025) puts the source files `btree.h` and `btree.c` into one text content block of a message with the role `user`. The marker that turns on caching for the block is the key `cache_control` with the value `{"type": "ephemeral"}`.

```python
context_block = {
    "type": "text",
    "text": source_code,  # btree.h and btree.c
    "cache_control": {"type": "ephemeral"},
}
message = {"role": "user", "content": [context_block]}
```